**Q: I've got two projects going. One is a script that automates things on our company's own Zoom account, and the other is a product I'd like other Zoom customers to install. Which OAuth flow goes with which?**

They take different flows. The decision matrix in the OAuth guide of the Zoom plugin (a partner-built Claude plugin in anthropics/knowledge-work-plugins) assigns backend automation on your own account to Server-to-Server (S2S) OAuth, whose grant type is `account_credentials`. A SaaS app for other Zoom users goes to User OAuth, whose grant type is `authorization_code`. The grant type is the `grant_type` value sent when requesting a token. For your two projects, the internal script uses `account_credentials` and the installable product uses `authorization_code`.